Turn after turn, an agent's system prefix stays the same while new messages collect at the end of the conversation. The Claude API's recommended prompt caching setup for multi-turn agents treats these two regions differently. The growing tail is left to top-level automatic caching, provided that automatic caching is available. The unchanging system prefix gets a single explicit breakpoint.